# Timeline: From Part 3 to the Closing Offer in employment-legal Setup

This sequence covers the later stages of the cold-start-interview skill in the employment-legal plugin of Anthropic's claude-for-legal repository.

**Stage 1: the infrastructure question.** Part 3 runs about 3-4 minutes, and before any documents are requested the skill has Claude ask about leave data. Does the company use an HRIS (an HR system such as Workday, BambooHR, Rippling or ADP, or something else) to track employee leave, and can legal read it? Read access means the system's name is noted. No HRIS, no legal access or no leave tracking module each lead to the note "manual".

**Stage 2: seed documents.** The user supplies the handbook and recent employment documents.

**Stage 3: the jurisdiction table.** The skill calls this its core output. Every state or country in the company's footprint gets a row under the columns Jurisdiction, Special rules and Auto-escalate.

**Stage 4: the practice profile.** Following the template at `${CLAUDE_PLUGIN_ROOT}/CLAUDE.md`, the completed profile is written to the plugin config. The key sections are the jurisdictional footprint, the hiring and termination review triggers, the high-risk flags, and the jurisdiction-specific escalation table.

**Stage 5: the offer.** Once the profile exists, the user is asked "Want to see what I can help with?" A yes brings up a specific, tailored list of what the plugin does best. The recommended first step is to run `/termination-review` on a hypothetical termination, described as the skill most likely to surface how the risk calibration reads. This offer is meant to solve two problems together: the user may not know what to do first, and may not know what the plugin can do. If the user already named a concrete first task during the interview, the stage is skipped.